**Three user categories in Anthropic's corporate-legal setup**

Whether a person is a legal professional, has an attorney to consult, or is handling matters alone determines which of three categories they pick. Attorneys, paralegals and legal ops staff under attorney oversight choose option 1. Non-lawyers who can turn to an in-house or outside attorney choose option 2. Non-lawyers with no regular attorney access choose option 3. This question about the day-to-day user belongs to Part 0, the first block of the cold-start-interview skill that sets up the corporate-legal plugin in the anthropics/claude-for-legal repository.